**Q: We rolled out Claude in Chrome across our Enterprise org a while back. To get the Cowork side panel, do I have to make everyone uninstall and reinstall? I'm dreading the tickets.**

You can skip the reinstall. If your Enterprise organization already uses the Claude in Chrome browser extension, users see the Cowork side panel automatically once you enable Cowork in the cloud in Organization settings > Cowork. Their side panel then runs as a Claude Cowork session instead of the classic panel, and they don't need to reinstall anything. One exception applies: with the HIPAA configuration applied to Claude Code (local mode) and Cowork (local mode), Cowork in the cloud isn't available, so users keep the classic side panel.